Four gaps shape what a Claude Enterprise reviewer can learn about recurring work in the cloud. Sessions from a deleted task are unrecoverable through the API. Creating, editing, and deleting tasks leave no Activity Feed entry. The tasks themselves have no endpoint for listing, retrieval, or deletion. Most Claude Code cloud scheduled task runs never appear in the remote session list, although a run inside a project in the new projects experience can. Together these are the Compliance API's limits for scheduled tasks. Cloud runs of Cowork scheduled tasks do show up in that list.